Omnisend MCP provides seven tools, according to its Claude marketplace listing. Omnisend MCP is the listing for building, analyzing and improving Omnisend marketing from Claude, and each of its tool names begins with the prefix `omnisend_`. In the order listed, which is alphabetical, the tools are:

```
omnisend_create
omnisend_delete
omnisend_query
omnisend_reference
omnisend_search
omnisend_tool_schema
omnisend_update
```